**Q: In the Claude API, can I send an instruction that applies for now and stops being visible once the conversation moves on?**

Use a turn-scoped system message. It is an entry in the `messages` array with `role: "system"` and `clear_at: "next_user_message"`:

```json
{"role": "system", "content": "First privately list what you need next; then request every item that doesn't depend on another's result in this one response.", "clear_at": "next_user_message"}
```

As soon as a later user message exists in the array, the API clears the earlier turn-scoped copies. If you repeat the message every turn, as in a Claude Fable 5.1 agent loop that nudges the model to batch tool calls, the model reads only the newest copy. The feature is in beta and requires the header `mid-conversation-system-clear-at-2026-08-21`.